To create, update or delete Zoom meetings, an app requests the OAuth scope `meeting:write`, or `meeting:write:admin` to act across all account users. Viewing meeting details takes `meeting:read` or its account-wide form `meeting:read:admin`, and full meeting access takes `meeting:master` or `meeting:master:admin`. This set of meeting permissions is given in the scopes reference belonging to the partner-built Zoom plugin for Claude, hosted in the anthropics/knowledge-work-plugins GitHub repository.